**Testing a valuation against history and against peers**

When a valuation implies a multiple outside the range at which the company has historically traded, an explanation is required. When it puts the company at a premium or discount to its peers, fundamentals should support the gap, with growth, margins and market position as the factors to examine. In the initiating-coverage skill of the anthropics/financial-services repository, these two Task 3 sanity checks are called the Historical Multiple Check and the Peer Comparison, respectively.